# Questions and answers: managing a long session in Claude Code 2.1.260

**When does a session on a 1M-context model compact?**
Auto-compact is Claude Code's automatic compaction of a session's context. Version 2.1.260 improved it for 1M-context models, so Opus and Fable sessions compact shortly before the 1M-token limit. Recovery compaction on very large contexts no longer times out at 10 minutes.

**Does changing effort partway through cost the prompt cache?**
On Claude Fable 5.1 it does not, as of 2.1.260: changing effort mid-session with `/effort` no longer invalidates the prompt cache.

**Where is the reason for a cache miss shown?**
Both `/cost` and the `prompt_cache` field of the status line show a likely cause, a feature added in 2.1.260. Examples are that tool definitions or the system prompt changed, or that the session sat idle past the TTL (time to live).

**How can accumulated edits be followed?**
In fullscreen mode, `/diff` toggles a panel beside the conversation that displays uncommitted changes as Claude edits.

**Does clearing the screen lose earlier messages?**
No. In fullscreen mode, `ctrl+l` / `cmd+k` clears the transcript view as a terminal `clear` would, and scrolling up brings earlier messages into view.

**What did sessions outside the interactive terminal gain?**
The desktop app, Remote Control and other headless (`-p`/Agent SDK) sessions got a text form of `/advisor`: `/advisor`, `/advisor <model>` and `/advisor off`. Headless sessions also got `/reload-plugins`, which therefore appears in the Claude Code Desktop and SDK command lists.